One landing page on a furniture maker's site seems to be underperforming, and Hana, the marketing lead, wants all of its numbers in one place. She also suspects that other pages have problems hurting their search ranking.

Rampify, a plugin in the Claude marketplace, handles both requests from within Claude. Hana can have her whole site scanned for SEO (search engine optimization) issues. Alternatively, she can pull every metric for one page in one call. That single call includes Search Console clicks, impressions and queries, so she sees the page's search figures together with the terms people searched for. The site-wide scan suits her broad worry about hidden problems, while the one-page pull suits her question about the landing page. Rampify requires an account with a site added, and connecting Google Search Console is the optional step that adds performance data.